Service accounts, which the Anthropic Terraform provider creates with the `anthropic_service_account` resource, represent a workload such as a CI pipeline on the Claude API. Declaring one grants no access, because the account is purely an identity. Its abilities come from two other places: the workspaces it has been made a member of, and the Workload Identity Federation rules that name it as their target. In Terraform, those are the `anthropic_workspace_service_account` and `anthropic_federation_rule` resources.